A difference in capitalization between what a Claude skill writes and what an MCP server defines matters, because tool names are case-sensitive. An author whose skill loads but whose MCP calls fail should therefore compare each name in the skill with the MCP server's documentation. Anthropic's guide to building skills for Claude lists this check among its MCP troubleshooting steps as "Verify tool names."